Diego, a freelance developer building a booking site for a yoga studio, has an Anthropic account with a key. He has no cloud provider to go through and simply wants Claude to help on his GitHub pull requests and issues.

The direct Anthropic API fits his case, and it is the default authentication method of Claude Code Action, the general-purpose Claude Code action for GitHub PRs and issues. A workflow step uses `anthropics/claude-code-action@v1` and passes the key through the `anthropic_api_key` input, read from a secret named `ANTHROPIC_API_KEY`:

```yaml
# For direct Anthropic API (default)
- uses: anthropics/claude-code-action@v1
  with:
    anthropic_api_key: ${{ secrets.ANTHROPIC_API_KEY }}
    # ... other inputs
```

Because this method is the default, Diego's step carries none of the inputs that select a cloud provider (`use_bedrock`, `use_vertex` or `use_foundry`).